An IT administrator at a consulting firm got spending approval using the upcoming cost shown in the company's Claude settings. When the invoice arrived, its total was higher, and her manager asked for an explanation.

The gap she overlooked is tax. On a Claude Team plan purchased directly on the web, the Projected total displayed in Organization settings > Billing doesn't include tax, so it will be lower than the total on the invoice. Anthropic calculates the tax from the organization's billing address and includes it on the invoice itself.

For future approvals, the administrator should present the Projected total as a pre-tax figure and leave room for tax on top of it. Because the billing address determines the calculation, she can also have an owner confirm that the billing details in Organization settings > Billing are current; updates apply to future invoices only.